**Q: Style guide is fixed, the sentence to check changes per call. What should the `messages` JSON look like for Claude API prompt caching?**

Give the user message two text blocks instead of one string. The fixed style guide goes first and carries `cache_control`, the marker that sets the cache breakpoint. The changing text goes second, unmarked:

```json
"messages": [{"role": "user", "content": [
  {"type": "text", "text": "<shared context>", "cache_control": {"type": "ephemeral"}},
  {"type": "text", "text": "<varying question>"}
]}]
```

The second block has no marker because it differs every time. If the breakpoint came after it, each call would write a separate cache entry that nothing reads. With the marker on the first block, calls that share the same context match the cached prefix.